An infrastructure engineer runs one Zoom app for many customer accounts spread across the world and has to decide where each customer's data gets written. For a multi-tenant app like this, the Zoom plugin's Marketplace Publishing & ISV Guide handles data residency by reading the account's `data_residency_region` from its account info and storing the data with a storage client for the matching region.

```javascript
async function getStorageRegion(accountId) {
  const accountInfo = await zoomClient.getAccountInfo(accountId);

  const regionMap = {
    'US': 'us-east-1',
    'EU': 'eu-west-1',
    'AU': 'ap-southeast-2',
    'IN': 'ap-south-1'
  };

  return regionMap[accountInfo.data_residency_region] || 'us-east-1';
}

async function storeData(accountId, data) {
  const region = await getStorageRegion(accountId);
  const regionalStorage = getStorageClient(region);

  await regionalStorage.put(data);
}
```

In this example US maps to `us-east-1`, EU to `eu-west-1`, AU to `ap-southeast-2` and IN to `ap-south-1`. Any value outside those four falls back to `us-east-1`.